Arjun runs two agent environments on one EKS cluster, staging and production, each installed separately. Staging came first and is now surplus, so he plans to remove it today.

He should check what that release owns. For Claude Managed Agents sandboxes, `helm uninstall` of a `cma-sandboxes` release takes the dispatcher, the network policies and whatever the chart keeps outside the namespace. Two things can live outside it. One is the cluster-wide binding that lets the dispatcher ask the cluster who a sandbox's token belongs to. The other, on `eks`, is the RuntimeClass, when that release created it.

A RuntimeClass belongs to the whole cluster, and the sandboxes of every environment run under it. Arjun's staging release created it, while production was installed with `--set runtimeClass.create=false`. The release that created the RuntimeClass has to be removed last, so staging cannot be uninstalled before production.